**Membership decides which private channels Claude can search**

Asking Claude about a discussion in a private Teams channel works only if you belong to that channel. Non-members get nothing from it, because Claude can't search a private channel that is hidden from the person asking. The reason is that the Microsoft 365 connector, used with a work or school account, gives Claude the same access as your own Microsoft 365 permissions.